An integration built while the Claude Skills API, which manages Agent Skills, was in beta continues to work until you decide to change it. New code needs no beta header at all. What determines whether a request gets the older beta response shapes or the current ones is the presence of `anthropic-beta: skills-2025-10-02`: sending it preserves the beta shapes, and dropping it moves the request to the current set.